The spreadsheet exported from a test harness says a warehouse-scheduling agent costs a certain amount per run, and the developer is about to paste that figure into a customer pricing proposal. The number may not be what a Claude API customer pays. An eval harness keeps its own cost ledger, and it may count cache reads and cache writes differently from how the API bills them, which is by exact token counts from the cache breakpoints. The same run can differ materially in reported cost from one accounting to another.

Before quoting any absolute cost, the developer should check how the ledger prices cache reads and writes. For every model × effort combination tested, the report should also state its billing basis, such as the harness's own ledger or API-style billing.